North Carolina, Indiana and Missouri all let the command-line tool curl fetch their Medicaid policy without a login, according to the state Medicaid policy checklist in the fraud-detection skill of Anthropic's anthropics/healthcare repository. North Carolina publishes about 150 numbered Clinical Coverage Policies as direct-download PDFs. Indiana publishes about 60 IHCP Provider Reference Modules as per-topic PDFs at `/files/modules/<slug>.pdf`. Missouri's MO HealthNet has about 40 program manuals, whose `/media/pdf/<slug>` wrapper pages lead mostly to dated DOCX files and otherwise to PDFs.